`SELF_HOSTED_AGENT_PROXY_BLOCK_DANGEROUS_CLOUD_CALLS` is an environment variable of Claude Code's self-hosted Agent Proxy. It adds best-effort blocks on sessions' calls that can expose secrets, cloud credentials, or the proxy's machine. It applies to calls that use a secrets file entry with `identity: aws_credentials` or `identity: gcp_access_token`, and in part to a `gcp_id_token` entry. By default it's empty and blocks none of these calls. Because the blocks are best effort, rely on the identity's AWS permissions or Google Cloud roles as the limit.